`claude_insights_report_viewed` covers a Smart Report, an aggregate analysis of organization usage, being viewed or downloaded in its default rendering. That rendering identifies no member of the organization. The Claude Compliance API (`GET /v1/compliance/activities`) keeps the other case under its own type: a view or download of the rendering that attributes findings to individual members is logged as `claude_insights_report_attribution_viewed`.